When a task on the Claude API has to be fast and cost-effective, the model that fits is Claude Haiku 5.5, selected by setting `model` to `claude-haiku-5-5`. Some tasks call for speed and intelligence together. For those, the matching choice is Claude Sonnet 5.6, which a Messages API request selects with the ID `claude-sonnet-5-6`.